**Which environment variables exist for Zoom's Probe SDK?**

Five optional `.env` keys appear in the probe-sdk skill reference of the partner-built Zoom plugin, in the GitHub repository anthropics/knowledge-work-plugins:

- `PROBE_JS_URL`: override URL for the probe runtime JS
- `PROBE_WASM_URL`: override URL for the probe runtime WASM loader
- `PROBE_DOMAIN`: domain target for diagnostic probes
- `PROBE_DURATION_MS`: probe duration in milliseconds
- `PROBE_CONNECT_TIMEOUT_MS`: probe connect timeout in milliseconds

The reference labels these keys "app-level conventions". They are names for the application's own configuration, and the Probe SDK itself requires none of them or any other `.env` key.